**Q: I'm new to this. My company reaches Claude through a cloud platform, and our backend is PHP. Does Anthropic's PHP library have clients for those platforms?**

It does. Version 0.6.0 of the Anthropic PHP SDK (anthropic-sdk-php), released on 2026-02-19, added three platform clients at once: a Bedrock client, a Foundry client and a Vertex client. If your company uses one of those three, 0.6.0 is the earliest version that has the matching client.

More clients followed in later releases. A Bedrock Mantle client was added in 0.11.0 (2026-04-07), and an AWS client for Claude Platform on AWS was added in 0.21.0 (2026-05-11).